**Getting 503s and the odd 429 from the EFS list endpoint: open a ticket?**

*Our nightly job requests the eligibility list for Enterprise Frontier Safeguards (EFS), which we offer to our customers on Claude Platform. It has returned 503 and 429, and one request to mark a customer as eligible came back 400.*

Those three codes are handled through the procedures themselves. For a 400, 429, or 503 error on the list request, follow the procedure for downloading the list with the API. For the same codes on a mark request, follow the procedure for marking each eligible end customer. A 404 error when you download the list's file belongs in this group too. It differs from a 404 on the request for the newest list version, which has separate checks.